Following Claude's todo list from Python means running a session, configuring it, telling assistant messages from user messages, and telling tool calls from tool results. In the Python Agent SDK those jobs map to `query`, `ClaudeAgentOptions`, the pair `AssistantMessage` and `UserMessage`, and the pair `ToolUseBlock` and `ToolResultBlock`. The stream is asynchronous, so the loop is written as `async for message in query(prompt=prompt, options=...)` inside a coroutine that is launched through `asyncio.run(main())`. All six names come from the `claude_agent_sdk` package.

```python
from claude_agent_sdk import (
    query, ClaudeAgentOptions, AssistantMessage,
    UserMessage, ToolUseBlock, ToolResultBlock,
)
```